**A sample agent report in the Claude Agent SDK recipes**

Anthropic's claude-cookbooks GitHub repository includes a set of recipes for building agents with the Claude Agent SDK, and one of its examples is a Chief of Staff agent. A sample of that agent's written output is stored at `claude_agent_sdk/chief_of_staff_agent/output_reports/Q2_2024_Financial_Forecast.md`. The file is a financial forecast for the second quarter of 2024, prepared for TechStart Inc. That company is made up for the example, and every figure in the report is sample data rather than the accounts of a real business.

The report is a Markdown document that moves from the present position to future action. An executive summary opens it, followed by current metrics for cash, revenue and runway, meaning the number of months that the cash lasts at the current rate of spending. A table then forecasts cash flow month by month, and a list gives key financial ratios. The middle of the report estimates the impact of strategic initiatives and lays out a fundraising timeline. Risks appear next, together with mitigation strategies, and the recommendations are split into immediate actions and a medium-term strategy. An overall financial health score, 8.5/10 in the sample, sums up the assessment.

A closing note points beyond the report itself. It reads: "For detailed analysis or specific scenarios, consult with the financial-analyst agent." Readers who want more depth than the forecast offers, or who want a particular scenario examined, are therefore referred to the financial-analyst agent.